# Design note: migrating 300 ranges in an enforced IP allowlist

**Goal.** Swap 300 old address ranges for 300 new ones using the Claude API's Replace IP Allowlist endpoint, `POST /v1/organizations/ip_allowlist`. The API is in beta for Claude Enterprise and Claude Console organizations, not those managed through a cloud provider.

**Constraints.**

- Each call atomically replaces the entire list and drops whatever it omits. It leaves enforcement as it is.
- Additions and removals in one request may total at most 450. A direct swap needs 600 and would fail with 400 `ip_allowlist_too_many_changes`.
- A request cannot grow the list past 1,000 ranges (400 `ip_allowlist_too_many_ranges`). The `maxItems` of 5000 on `ip_ranges` doesn't lift that limit.
- New ranges may be no broader than `/8` for IPv4 or `/32` for IPv6 (400 `ip_allowlist_range_too_broad`).
- Changes normally apply within about 15 minutes and sometimes take longer. Meanwhile an added range can be refused and a removed one accepted.

**Plan.**

1. Send all 300 old ranges plus the 300 new ones. That makes 300 changes and a list of 600.
2. Wait for the change to apply, then move traffic to the new ranges.
3. Send only the 300 new ranges, which removes 300.

**Lockout risk.** Under enforcement the list cannot be empty (400 `ip_allowlist_cannot_remove_last_range`; add a range or turn enforcement off first), and it must cover the address the request comes from (400 `ip_allowlist_would_lock_out`). The API checks that one address only. Step 3 could succeed and still shut out other systems, so confirm their addresses against the new list first.